A wedding-planning app has shipped three prompt versions. One couple's chat began on version one, last succeeded on version two, and is now resuming under version three. Which prompt should the app send?

It should send version two. With preserved thinking on the Claude API, a replayed `thinking` block is checked against the conversation that preceded it, `system` and `tools` included. The chat's newest thinking was produced after version two, so going back to version one makes that thinking invalid, and version three is a fresh edit. The app keeps each chat on the `system` and `tools` of its last successful request and uses version three for new chats.

Some changes do reach running chats. A tool removed or an instruction changed for safety is appended as a `tool_removal` block or system message. A secret, injected text or personal data that must be deleted gets removed, along with all thinking blocks.